# How to run storefront-mcp-server during development

This procedure starts storefront-mcp-server, the MCP server that a hosted shopping agent on Managed Agents calls in the `anthropics/commerce-agents` repository. Unless given another backend, it serves the retail example's mock storefront through its `StorefrontBackend`.

**1. Run the tests.** They connect over an in-memory MCP session and exercise the server's tools.

```bash
pytest shopping-agent/managed-agents/storefront-mcp-server/tests
```

**2. Set any environment variables you need.** The server reads `STOREFRONT_MCP_HOST`, `STOREFRONT_MCP_PORT`, `STOREFRONT_MCP_USER_ID`, `STOREFRONT_MCP_SESSION_ID` and `STOREFRONT_MCP_MEMORY_FILE`.

**3. Start the server.** It listens at `127.0.0.1:8200/mcp`.

```bash
python shopping-agent/managed-agents/storefront-mcp-server/storefront_mcp_server.py
```

**4. Leave it on loopback.** Loopback is the local-only address, such as `127.0.0.1`. The server refuses any other host unless `STOREFRONT_MCP_UNSAFE_ALLOW_NO_AUTH=1` is set. Setting that variable is a statement that your authenticating gateway sits in front of the server; see `commerce_common.mcp_server`.

**5. Reach it through a tunnel.** During development, use an HTTPS tunnel that meets two conditions. It must terminate on loopback, and it must rewrite the `Host` header to `127.0.0.1:<port>`, which is `127.0.0.1:8200` when the server listens on port 8200. If the header is not rewritten, the server's DNS-rebinding check answers with HTTP 421.